**Six decisions behind a nonprofit's Claude AI use policy, starting with purpose**

"Make six decisions" is the drafting step in Claude Academy's nonprofit tutorial, which covers Claude Team and Enterprise plans. The admin in charge of the organization's Claude settings works through the six with the signer, the person who will sign the policy, and each decision becomes a short section of the AI use policy. Purpose is decision one. It explains why the organization uses AI and is framed around the time AI gives staff back.